The `anthropic_effective_spend_limits` data source, part of the public beta Anthropic Terraform provider, defines three variants named `organization_service`, `rbac_group` and `seat_tier` under both `items.scope` and `items.source`. Each has one read-only String attribute. Inside `organization_service` it is called `service`, inside `rbac_group` it is `rbac_group_id`, and inside `seat_tier` it repeats the variant's own name, `seat_tier`. The schema gives these three Strings a type but no description.